**Q: I skipped setup for the IP Counsel plugin. I gather I can still try the trademark clearance skill on default settings?**

Yes. If the practice profile for the `ip-legal` plugin in anthropics/claude-for-legal still contains `[PLACEHOLDER]` or `[Your Company Name]`, the `clearance` skill offers two choices. You can run `/ip-legal:cold-start-interview`, which takes 2 minutes and configures the profile so that the run is tailored to your practice. Or you can say "provisional", and the skill runs against generic defaults: US jurisdiction, middle risk appetite, lawyer role and no playbook. Every output from that run carries this tag:

```
[PROVISIONAL — configure your profile for tailored output]
```